**Telling the Anthropic Terraform provider which organization to use for Claude Tag**

*Q: I exported my admin key and installed Anthropic's Terraform provider. Is the key enough, or does the provider need more config before I add Claude Tag channels?*

There is one more piece. In the provider block, set `organization_id` to the ID of your Claude Enterprise organization.

The two items go in different places. The Enterprise Admin API key comes from the `ANTHROPIC_API_KEY` environment variable, while the organization ID is written in the provider block of your Terraform configuration. You need both, along with the Claude Tag API's own prerequisites, before managing Slack channels or workspaces with the `anthropic_beta_claude_tag_*` resources. The Claude Tag API is in beta and is offered to Claude Enterprise organizations only.